**Can a helper's report give orders?**

A tech lead has Claude Code hand part of a code survey to a helper agent. Some files in the vendor folder contain sentences written like commands. He worries that if the helper quotes them in its report, the main agent could mistake them for directions belonging to the session.

Claude Code 2.1.277 changed how such reports arrive. The helper is called a subagent, and its results now reach the main agent under a header marking them as subagent output. The result itself is indented beneath that header.

The stated reason matches his concern: text in a subagent's result cannot pass as the session's own instructions. The header and the indentation set the subagent's words apart from them. The changelog lists this as changed behavior, and he gets it by running version 2.1.277 or later.